**Q: Citations from the commercial-legal plugin get verified out of the box, right?**

No, verification depends on a connected research tool. The `cold-start-interview` skill of the commercial-legal plugin, in Anthropic's claude-for-legal repository, tells Claude to prompt you to connect one before your first contract review. The scripted wording is: "Without one, I'll flag every citation as unverified — with one, I verify them against a current database." How you connect depends on where you run the plugin. In Cowork, go to Settings → Connectors. In Claude Code, authorize the tool when a skill prompts you. Until you do, expect each citation in the plugin's output to carry an unverified flag.